Having access to Security posture does not guarantee that the Compliance API will return an organization's results, because the endpoint may not serve that organization. Results are also withheld once the Security posture page is turned off, outside Claude Enterprise, and wherever the feature is unavailable (a Claude Console organization is one example). Sometimes the availability check cannot be made, so trying again later can work. All of these reach the caller of `GET /v1/compliance/organizations/{organization_id}/security_posture` as a 404 `not_found_error`.